Developers in Rust and in C# take slightly different paths to Claude Platform on AWS. A Rust project turns on a feature of the `anthropic` crate with `cargo add anthropic --features aws`, then builds its client from the environment:

```rust
anthropic::platforms::aws::Client::from_env()?
```

A C# project adds a package with `dotnet add package Anthropic.Aws`, then instantiates:

```csharp
new AnthropicAwsClient()
```

Both require a region and a Claude workspace ID, supplied for example through `AWS_REGION` and `ANTHROPIC_AWS_WORKSPACE_ID`, since neither has a default.